Four stages make up the core startup lifecycle as Anthropic describes it: Idea, then MVP, then Launch, then Scale. To show what each stage can look like in 2026, Anthropic laid out its goals, its exit criteria, the ways it commonly fails, and the AI-powered exercises suited to it. That stage-by-stage remapping is the structure of "The founder's playbook," published on May 14, 2026.